**Our config stores spending limits as dollar values with two decimals. Can I send those straight through as a Managed Agents budget?**

Convert them first. The `amount` in a Claude Managed Agents (beta) session budget takes no decimals, so a value like `"25.00"` is rejected. It has to be a whole number of US cents, written as a string, greater than zero and free of leading zeros. In the Python SDK, a $25 limit becomes:

```python
budget={
    "type": "limit",
    "max_list_cost": {"amount": "2500", "currency": "USD"},
}
```

Don't simply drop the decimal part, because `"25"` means 25 cents. The field is a string instead of a number so that float rounding is never applied to your cap.